# Questions when porting a session store app from TypeScript to Python

A session store is a `SessionStore` adapter that mirrors Claude Agent SDK transcripts to external storage. Both SDK languages support it, with a few differences that matter in a port.

**Does a resume from the store work the same way?**
The mechanism is shared. Once the store returns a transcript, the SDK places it in a temporary config directory, points the subprocess's `CLAUDE_CONFIG_DIR` there, and removes the directory at the end of the run. The local transcript from that run disappears with it, so only the store keeps a durable copy.

**Why does the Python port report `Not logged in` on resume?**
Python seeds the temporary directory with credentials and `.claude.json` and nothing else. An app that authenticates through `apiKeyHelper` in the user `settings.json` loses its helper there. Defined in managed or project settings, `apiKeyHelper` still works, as `CLAUDE_CONFIG_DIR` has no effect on where Claude Code reads those files.

**Is `continue_conversation=True` a drop-in replacement for `continue: true`?**
They differ when the store has nothing. The SDK then uses your real config directory, where TypeScript's `continue: true` starts a fresh session and Python's `continue_conversation=True` continues from the newest local session.

**What does `resume` do when the store has nothing?**
Both languages behave alike. The session ID goes through to the subprocess, which resumes the local transcript just as `resume` would without a store.

**What is the Python name for `persistSession: false`?**
There is none. In TypeScript the option can't be paired with a store anyway: it turns off the local writes from which the mirror is built, and the SDK throws at startup.